**What value goes in `mcp_server_name`**

`mcp_server_name` tells an `mcp_toolset` entry in Claude Managed Agents which MCP server it grants access to. Its value matches the `name` of a server listed in the agent's `mcp_servers` array, here `github`. The example also sets the `auto` policy, under which calls to that third-party service can run unreviewed.

```json
{
  "mcp_servers": [{ "type": "url", "name": "github", "url": "https://mcp.example.com/github" }],
  "tools": [
    { "type": "mcp_toolset", "mcp_server_name": "github", "default_config": { "permission_policy": { "type": "auto" } } }
  ]
}
```